Shareable links are the new feature in a film studio's script-coverage tool. The link stores the viewer's place in a long list of Claude Managed Agents (beta) records, but the recipient's own saved preferences for sort direction, filters and rows per screen get applied on top. Some links open fine and others fail with HTTP 400.

The saved place is a cursor, the opaque `next_page` or `prev_page` value from an earlier response, sent in the `page` query parameter. On endpoints that support sorting, the cursor encodes the `order` (`asc` or `desc`) of the request that produced it. Reusing it with a different `order` returns 400. Filters and `limit` may change between paginated requests, so those preferences do no harm.

The link should store `order` beside the cursor and send both together. A recipient who wants the other direction starts from a request with no `page` value.